**Attaching an AWS KMS key to a Claude Platform on AWS workspace**

Putting an AWS KMS key on a Claude Platform on AWS workspace takes two stages, both at `platform.claude.com/data-controls/retention`, the Claude Console's **Data retention** page. Attachment is the second stage: pick the workspace from the page's top dropdown and choose the key under **Encryption key**. The key must already be registered, which an Admin does with the dropdown set to **Organization**, in the section named **Encryption keys**.